Validate Plugin Marketplace Repository (`POST /v1/organizations/plugin_marketplaces/validate_repository`) records nothing on the Compliance API activity feed. The endpoint is part of the Plugins API for Claude Enterprise organizations, and it checks whether a plugin marketplace in a public GitHub repository would synchronize into claude.ai without connecting or storing that marketplace. A call to it leaves no entry on the feed.